A senior developer is tired of finding passwords checked into repositories and slowdowns that slipped through review, and wonders whether an automated check on every proposed change would be taken seriously by engineers. At ABC Legal, a U.S.-based legal document delivery company that runs a fleet of Claude Managed Agents, this job belongs to an agent called the AI Code Reviewer. According to Anthropic's August 2026 customer story, it reviews every pull request across four codebases. It runs multi-model analysis to catch three kinds of problem: security bugs, performance regressions and committed credentials. The story reports that ABC Legal's engineers now wait for the AI Code Reviewer's review before merging.